**"What NOT to do" in gmail-fetch.md**

`gmail-fetch.md`, the Gmail reference file of the contract-review skill in Anthropic's Small Business plugin, ends with a part titled "What NOT to do". It sets two prohibitions for Claude. The first is "Do not read emails unrelated to the contract (no general inbox trawl)." The second is "Do not send any reply or draft email during the review workflow." One rule limits what Claude reads in Gmail, and the other rules out outgoing mail and drafts while the review is under way.